**Confidence Plugin for Claude Code: Slash Command or Plain Request?**

The Confidence plugin lets Claude Code work with Spotify Confidence, a platform for feature flags and experiments. Some jobs begin with a slash command, an instruction typed with a leading forward slash, and others begin with a sentence addressed to Claude. The job at hand decides which to use.

**If you are setting up a new Confidence account**, run the onboarding command and follow the setup wizard:

```
/confidence:onboard-confidence
```

The guided onboarding includes inviting users, setting up SDK clients and configuring a data warehouse. The warehouses it covers are Snowflake, BigQuery, Databricks and Redshift.

**If your flags live on another platform**, use a migration command. The name after `migrate-` identifies the platform being left: `/confidence:migrate-eppo`, `/confidence:migrate-optimizely`, `/confidence:migrate-posthog` or `/confidence:migrate-statsig`.

**If you want to work with flags in Confidence**, ask Claude in natural language. To see what is live, say "list all active flags". A new flag can be requested with a sentence like "create a feature flag for the new checkout flow". To check values for a group of users, ask Claude to "resolve flag values for user segment X".

**If you need reference material**, stay where you are. The plugin can search Confidence's documentation and its SDK integration guides, so looking something up does not mean leaving the workflow.